A head of sales at a young software company is unsure how to structure commissions for her first three hires. One opinion would not settle it. She wants to see how several experienced people would approach the problem and where they disagree.

According to its listing in the Claude marketplace, the SuperMe connector supports this sequence inside Claude. She starts by asking a business question, in her case about commission plans, to find the people with the most experience on that problem. She then gets instant perspectives grounded in those people's work and can compare the answers with one another. If the comparison raises new questions, SuperMe says she can go deeper in two ways: with that whole group, or with individual profiles. She might continue with the group on overall plan design and turn to a single profile whose answer fits her company best.